# Worked example: four failed `tools/call` requests in MCP 2026-07-28

Consider a server that implements the Model Context Protocol (MCP) specification version 2026-07-28 and receives four `tools/call` requests, each of which goes wrong in its own way.

Three of them end in a JSON-RPC `Error` object. That object needs a numeric `code` for the error type and a `message` string that SHOULD stay within a concise single sentence. It can also carry `data`, whose value the sender defines, for example nested errors or further detail.

**Request 1 names a tool that the server does not have.** The parameters fail validation, so the answer is `InvalidParamsError`, the `-32602` error for invalid or malformed method parameters.

```json
{ "code": -32602, "message": "Unknown tool: invalid_tool_name" }
```

**Request 2 sends `arguments` as a string.** The request does not satisfy the `CallToolRequest` schema, which is again `-32602`.

```json
{ "code": -32602, "message": "Invalid params for tools/call: 'arguments' must be an object" }
```

**Request 3 is well formed, but one argument is invalid for the tool.** The tool exists and `arguments` is an object. MCP treats this as a tool execution error, so the server reports it with `isError` set to true and does not return `InvalidParamsError`.

**Request 4 is valid, but the server hits a condition it did not expect and cannot fulfill the request.** The fitting type is `InternalError`, code `-32603`.

```json
{ "code": -32603, "message": "Internal error" }
```

Requests 2 and 3 are the pair most easily confused. In request 2 the call itself breaks the `CallToolRequest` schema, while in request 3 the fault is in the tool arguments.